A graduate student loads a dataset that a collaborator had already processed, tries to set up a model, and gets the message "X should contain integers". The scvi-tools data preparation reference in Anthropic's Bio-Research plugin traces this error to normalized data in `adata.X`, the main matrix of the AnnData object. scvi-tools needs raw integer counts, not normalized values. The solution is to pass `layer="counts"` so the model reads the layer where raw counts are kept:

```python
if 'counts' in adata.layers:
    print("Found counts layer")

scvi.model.SCVI.setup_anndata(
    adata,
    layer="counts"
)
```

This works only if raw counts were saved. The reference calls it critical to preserve them before any normalization, with `adata.layers["counts"] = adata.X.copy()`. It also suggests looking in `adata.raw` when `X` appears normalized.